One night a Vercel web engineer wrote down all he knew about performance and making things feel fast, producing a "web bible" that needed a distribution format. Vercel ruled out blog docs as too slow and an MCP server as too heavy for material that was basically documentation. Andrew Qu, the company's Chief of Software, helped repackage it with nested directories as a skill, a format then only a couple of months old. Millions of impressions followed for what was Qu's first skill, announced as a React best practices skill.